Players of an indie fantasy game complain that the innkeeper sounds like a vending machine. His lines come from a spreadsheet of canned replies, and anyone who asks about his past gets the same sentence about ale prices.

A current Claude model fits this problem because its responses are engaging, a quality that suits applications built on rich, human-like interaction. A character who holds a real conversation with the player is that kind of application.

The studio's developer can send each player message to a model through the Claude API, with a prompt that describes the innkeeper. Claude Sonnet 5.6 (`claude-sonnet-5-6`) is one candidate: Anthropic describes it as the best combination of speed and intelligence, and its comparative latency is listed as fast. If the innkeeper's speeches run longer than the dialogue box allows, prompt engineering can steer Claude Sonnet 5.6 toward shorter lines.